In Claude Code v2.1.282 or later, an uninstall checks whether the scope's settings still switch the plugin on. When Claude Code can't confirm that they have stopped doing so, the plugin remains installed and keeps all it had saved. For a plugin named `formatter`, the failure line from `claude plugin uninstall` goes on with `"formatter" was not uninstalled:` and identifies a settings file. Scripts using `--json` recognize this case by `failureCode: "settings_still_on"`.